**"Your Claude Console sign-in will stop working after a future update"**

This notice appears in Claude Desktop 4.23118.0 and later versions before 5.11492.0. It is shown to a user who selected a Claude Console organization that isn't among the organization IDs in `forceLoginOrgUUID`. Despite the wording, updating the app doesn't end the sign-in by itself. The sign-in stops only if `enforceConsoleSignInOrgList`, the key that makes the app refuse unlisted Console organizations, is `true`.